The evaluation for clinical-note-extract, a skill in Anthropic's experimental Claude for Healthcare plugin, lives in `evals/note-extract/`. It has 9 synthetic adversarial cases covering 15 trap types, a trap being a kind of extraction mistake a case is built to provoke. Each gold (expected-answer) field is tagged with the trap it tests, so accuracy can be reported per rule. The eval is run with:

```
bun evals/note-extract/scripts/cli.ts run
```